Kwame, a DevOps contractor for a Claude Enterprise customer, tries to clear an add-on's company-wide install rule and gets a 404. He checks the ID three times, and it is correct, so he suspects a broken URL.

The Remove Plugin Installation Setting endpoint of the Claude Plugins API (`DELETE /v1/organizations/plugins/{plugin_id}/installation_settings/{target}`) returns 404 in two situations that involve no typo. The first is a target that holds no setting of its own. A Plugin that already inherits its marketplace's default holds no `organization` setting, so removing the `organization` target finds nothing to delete. An RBAC Group with no setting of its own for that Plugin gets the same answer. The second is a member-owned Plugin, because the endpoint removes settings of organization-owned Plugins. Kwame should check who owns the Plugin and whether the target had a setting to begin with.